**How to work with knowledge base articles through the Zoom Virtual Agent API**

These steps follow the Virtual Agent endpoint reference in the Zoom plugin for Claude (repository anthropics/knowledge-work-plugins). They cover the operations under the Knowledge Management tag.

1. Start from the base URL. Paths are relative to `https://api.zoom.us/v2`. The canonical OpenAPI JSON is at https://developers.zoom.us/api-hub/virtual-agent/methods/endpoints.json.

2. Confirm scopes before writing code. Scope names are defined for each operation and are frequently granular, so the reference advises looking up the exact scopes on the Zoom API Hub operation page ahead of implementation.

3. Use the collection path to get or create articles. A GET request gets articles, and a POST request creates one.

```
GET  /km/kbs/{kbId}/articles    GetArticles
POST /km/kbs/{kbId}/articles    CreateArticle
```

4. Add `{articleId}` to act on a single article. One path accepts three methods, for retrieval, update and deletion.

```
GET    /km/kbs/{kbId}/articles/{articleId}    GetArticle
PUT    /km/kbs/{kbId}/articles/{articleId}    UpdateArticle
DELETE /km/kbs/{kbId}/articles/{articleId}    DeleteArticle
```

5. Use the sync paths for sync work. The POST operation creates a sync request, and the GET operation gets a sync identified by `{syncId}`.

```
POST /km/kbs/{kbId}/sync             CreateSyncRequest
GET  /km/kbs/{kbId}/sync/{syncId}    GetSync
```

The name at the right of each line is the operation ID. Note that `GetArticles` (plural) belongs to the collection path and `GetArticle` (singular) belongs to the path that ends in `{articleId}`.